**Q: What should my memory tool handler do if Claude tries to insert at line 50 of a 12-line file?**

Return an error. For the `insert` command of the Claude API memory tool (`memory_20250818`), `insert_line` is the line after which the text goes, and it has to fall within `[0, n_lines]`, where `n_lines` is the file's line count. A 12-line file therefore accepts 0 (the beginning) through 12 (after the last line). The recommended message template is:

```text
Error: Invalid `insert_line` parameter: {insert_line}. It should be within the range of lines of the file: [0, {n_lines}]
```

In your case, fill in 50 for `{insert_line}` and 12 for `{n_lines}`, giving a range of `[0, 12]`. Send it as the `content` of a `tool_result` block with `is_error` set to `true`.